**The event stream as the source of tool calls**

An event stream delivers a Claude Managed Agents (beta) session's events as they occur, and under async tools it is how a client finds calls to answer. Async tools let the agent work on while its tool calls run, so the session stays `running` as long as other work continues, and a webhook for a given call might never come. Keep the stream open. As an alternative, extend your event listing to sessions whose status is `running`.